**Q: I'd like a scheduled routine in Claude Code to publish a report as an artifact overnight. Will it sit there waiting for me to approve the publish?**

Not if it's a new artifact that only you can see and it requests no extra access. Claude Code 2.1.292, released October 6, 2026, changed routine runs so that they publish a new artifact visible only to you without asking for approval. The change covered scheduled runs and runs started with Run now. One exception remained: artifacts that request connectors or other access still ask. If your overnight report needs a connector, expect an approval request even on 2.1.292.